A statistician at a fisheries institute wrote her own reusable routine for cleaning survey data and published it from the research app on her workstation. Later she can't remember whether it stayed on that machine with her project files or went somewhere else.

What she published was a custom skill. When a member publishes a custom skill from the Claude Science desktop app, the app sends it to Anthropic, where it is stored with that member's claude.ai skills. That differs from her conversation history and project files, which the app keeps in a local folder that Anthropic doesn't host or sync. Those files are saved work that doesn't move automatically now that the standalone app has closed (December 16, 2026; January 8, 2027 for Enterprise), so she adds them at claude.ai/move-claude-science.